**Test plan: proving a new GitHub Actions WIF setup accepts and rejects the right runs**

*Scope.* A workflow uses Workload Identity Federation (WIF) to swap GitHub's identity token (a JWT) for an Anthropic access token. The federation rule under test has `subject_prefix: "repo:your-org/your-repo:*"` and `"ref": "refs/heads/main"` under `claims`.

*Test 1: the JWT reaches the file.* Run the fetch step and confirm that the file is written.

```yaml
- name: Fetch GitHub OIDC token
  run: |
    curl -sS -H "Authorization: Bearer $ACTIONS_ID_TOKEN_REQUEST_TOKEN" \
      "$ACTIONS_ID_TOKEN_REQUEST_URL&audience=https://api.anthropic.com" \
      | jq -r .value > "$ANTHROPIC_IDENTITY_TOKEN_FILE"
```

The command authenticates with the runner's request token as a bearer credential, adds the audience to the URL and stores only `value`.

*Test 2: a push to `main` is accepted.* The exchange passes if it yields an `access_token` prefixed `sk-ant-oat01-` and an `expires_in` measured in seconds.

*Test 3: a feature branch and a pull request are refused.* The `ref` claim exists to exclude both.

*Test 4: a sibling repository is refused.* The repository name in the prefix excludes the rest of the organization.

*Reading refusals.* Each denial looks the same: an opaque `401` `authentication_error` with the fixed text `Authentication failed`. The response cannot show whether a run was refused for the intended reason. Open the authentication history page in the Claude Console, `https://platform.claude.com/keys/workload-identity?tab=history`, where the attempt's entry gives the deny reason in most cases.

*If an expected pass fails.* Look first for `match_subject_prefix`. It marks the most common GitHub Actions-side cause, a `sub` claim whose format differs from the rule's prefix, since `sub` ends in `ref:...`, `environment:...` or `pull_request` depending on the event.